A junior associate preparing a client review packet sees small dagger marks next to two funds in a document Claude produced. He asks his senior advisor whether the firm is now saying those funds are a problem.

The marks carry the connected platform's finding. In Anthropic's Claude for Financial Advisors plugin, the fund-health rules treat fund health as the connected platform's finding about the holdings as they stand. Fund health here means the health flags that the platform puts on the funds held, along with the fund ideas beside them. The rules tell Claude to report this content attributed to the platform, to mark each flag with †, and to add one line beneath saying that the platform flagged it and that it is not a recommendation. The associate can read that line under the flags to see who raised them and what weight they carry.